Claude Opus 5.6's strict tool limit is 256 per request. A strict tool is one defined for strict tool use, and the number allowed in a request is among the API's schema complexity limits, which are higher on this model than on its predecessor. For comparison, a request to Claude Opus 5.5 can have 20 strict tools.